One shared function in a music-lesson scheduling app appends any summary block from Claude to the end of the history and leaves older messages alone. It serves one chat feature well and breaks a newer one with 400 errors.

The two features use different kinds of compaction on the Claude API, and their blocks sit in opposite places. With threshold compaction, the block follows the messages it summarizes, and the API drops those messages automatically, so appending works.

The newer feature uses on-demand compaction (beta, header `compact-2026-09-04`), requested with `"compaction": {"type": "summarize"}`. Its block goes first in `messages`, and the application itself removes the summarized messages. Summarized messages left in front of that block cause the 400 error `compaction_block_misplaced`. The app needs a separate path for on-demand results that replaces the sent messages with the returned assistant message.